# Three Kinds of Agents in `/feature-dev`, Compared

The `/feature-dev` command of the Feature Development Plugin (repository anthropics/claude-plugins-official) directs Claude to hand work to parallel agents at three points in its seven-phase workflow. Each group has its own count and its own way of dividing the job.

| Agent | Phase | How many | How the work is split |
|---|---|---|---|
| code-explorer | 2, Codebase Exploration | 2-3 | Different aspects of the codebase, such as similar features, high-level understanding, architecture or user experience |
| code-architect | 4, Architecture Design | 2-3 | Minimal changes, clean architecture or pragmatic balance |
| code-reviewer | 6, Quality Review | 3 | Simplicity/DRY/elegance, bugs/functional correctness, project conventions/abstractions |

The explorers study code that already exists. Each one traces it comprehensively to understand abstractions, architecture and flow of control, and each includes a list of 5-10 key files. Those lists create work for Claude: when the agents return, it is told to read every file they named and then give the user a comprehensive summary of the findings and patterns.

The architects propose competing designs. Minimal changes means the smallest change with maximum reuse, clean architecture aims at maintainability and elegant abstractions, and pragmatic balance weighs speed together with quality.

The reviewers examine the finished implementation, and theirs is the only group with a fixed size rather than a range. DRY, in the first reviewer's focus, stands for "don't repeat yourself." Claude is instructed to consolidate what the three report, pick out the highest-severity issues it recommends fixing, and let the user decide among fixing now, fixing later or proceeding as-is.